Some paths shouldn't be open to sandboxed commands until you say so. Claude Code v2.1.354 and later can block such a path, then show a permission prompt after Claude has finished its response, provided the blocked command's error names the path. You get this behavior by listing the path in `sandbox.filesystem.ask`, a key with no default value that user, project, local and managed settings all accept.